**Choosing between stability and freshness for Claude Code on Homebrew**

A Homebrew user who wants each new Claude Code version available as soon as it ships needs the latest channel, and its cask is `claude-code@latest`. One who would rather avoid releases with major regressions, and accepts being typically about a week behind, needs the stable channel, tracked by the `claude-code` cask:

```bash
brew install --cask claude-code
```

With either choice, updates come only from running `brew upgrade` with the installed cask's name.